**Q: I assumed an "institutional-grade" comps sheet has borders around every cell. Is that what Anthropic's comps-analysis skill does?**

No. The optional Excel formatting checklist in the comps-analysis skill (in the anthropics/financial-services repository) says that no borders are applied, for a clean, minimal appearance. The tidy look of the comparable company analysis comes from other choices: column widths are uniform, row heights are consistent (typically 20-25pt for data rows), and all metrics are center-aligned. Numbers are formatted with proper decimal precision and thousands separators. Because the checklist is marked optional and is to be adapted to user preferences, these points describe the skill's standard layout rather than a fixed requirement.